**Allow for your organization** is the deeper of two off switches for Inference hooks (Claude Enterprise) and sits in **Data and privacy** settings. Turning it off stops all checks and makes the Inference hooks settings unavailable until it is turned back on. The endpoint configuration, custom headers and signing secret are kept, just as they are when only **Enforce verdicts** is off. Turning it on again clears a tripped circuit breaker and forces **Enforce verdicts** off, so enforcement must be switched on again when you are ready.